**Four shortcuts that damage a hill-climbing eval**

Hill-climbing with `/claude-api hillclimb` means repeatedly editing a Claude-powered app and measuring it on a fixed eval whose cases are split into train (read while iterating) and test (held out). These four ideas sound sensible and are wrong.

**"Re-run just the cases the change targets."** Scores from different subsets cannot be lined up. The full eval, all cases at the chosen number of reps, runs in each round so that the whole score history stays directly comparable.

**"Keep concurrency low to be safe."** Slow passes slow the loop, because its cadence is set by how soon each pass ends. Push concurrency up to the rate limit. The condition is that retries back off with jitter; without that, in a shared-quota environment, another user's burst becomes a batch of zeros in your results.

**"Don't save test transcripts, so they can't leak."** The separation is enforced somewhere else: only train files are handed to the analysis that proposes the next change. Test traces still belong on disk, as both the report and the final before/after pairs are built from them.

**"Have the runner maintain the score table."** A runner's outputs are `vN/results.jsonl` for per-case results, `vN/summary.json` for the aggregate, and `vN/traces/<id>_rep<k>.json` for each transcript, where `vN` is the round's directory. The file `trajectory/scores.tsv` is derived. Either report builder, full or lite, regenerates it from those outputs.